A theme park's developer has been told to automate staff access to Claude Enterprise (claude.ai) and is hunting for a dedicated product with its own base URL. All he finds is the interface that a friend uses for a Claude Console organization.

That is the right one. User management for Claude Enterprise is part of the Admin API, a single set of endpoints under `https://api.anthropic.com/v1/organizations/`. The member and invite endpoints are the same ones that Claude Console organizations call. The group and custom-role endpoints, such as `GET /v1/organizations/rbac_roles`, belong to the same API but exist only for Claude Enterprise organizations, and custom roles are read-only.

Authentication differs: the two organization types use different Admin API keys. The park needs an Enterprise Admin API key whose scope matches the request, for example `read:members` to list members and `write:members` to send invites.